The AskUserQuestion tool, which Claude Code slash commands use to put questions with selectable options to a user, has two size ranges described in Anthropic's plugin-dev command-development skill. One tool call can ask 1 to 4 questions, listed in its `questions` array. Each question should offer 2 to 4 choices in its `options` array, and not more.